**Q: Can a Claude Code mod add or remove tools partway through a chat?**

Yes, a mod can change the main conversation's tool list on Claude Code v2.1.331 or later. It takes two steps. First invalidate the `tool.offer` hook, then return `isOffered` along with `breakPromptCache: true` from that hook:

```js
$.ui.invalidate('tool.offer')

// returned from your tool.offer hook:
return { isOffered, breakPromptCache: true }
```

Once the changed list is sent, the prompt cache starts over. Changing only a tool's description uses a different hook, `tool.describe`, which returns `{ description, breakPromptCache: true }` and needs v2.1.321 or later.